**Will a full-HD screen capture be accepted with resize rejection on? Need a yes or no.**

It depends on the Claude model's resolution tier, the class that sets its image limits. With `"transformations": { "oversized_image": "error" }` on the image block, the Messages API rejects any image that would be resized. A 1920×1080 capture fits within the high-resolution tier, so the setting doesn't reject it there. A standard-tier model would reduce it to 1456×819, so the request fails with a 400 `invalid_request_error`. The check isn't limited to one model either: the limits of every model that the request names are taken into account. Confirm the tier of each named model before assuming the capture passes.